**Worked Example: Importing Contacts and Inspecting the Logs with Resend**

Resend, a connector in the Claude marketplace, calls itself "Email for developers." By its own account it delivers transactional and marketing emails at scale and is the best way to reach humans instead of spam folders. This example follows a developer with a CSV file of contacts.

**First request: "Add a custom attribute for my contacts."** Resend calls these attributes contact properties. The matching tool is `create-contact-property`, and properties can also be listed, retrieved, updated and removed.

**Second request: "Import this CSV file."** The connector manages CSV contact imports. `create-contact-import` creates an import and `get-contact-import` retrieves one.

**Third request: "Look up one contact and put them in a segment."** `get-contact` and `add-contact-to-segment` correspond to these two actions. The connector manages segment memberships and topic subscriptions, and it can create, list, get, update and remove contacts.

**Fourth request: "Show me the API requests."** The connector lists Resend API request logs and inspects them. An inspected log includes the complete bodies of both the request and the response.

Every tool in this example has a hyphenated name built from a verb and a noun. Other tools follow that convention, among them `cancel-email`, `compose-broadcast`, `compose-template`, `create-api-key`, `create-automation`, `create-broadcast`, `create-domain-claim`, `create-webhook`, `duplicate-template` and `get-automation-runs`.